Claude's inline visuals, the diagrams it builds inside chat answers, depend on how the prompt is worded. Phrases such as "interactive," "let me adjust," or "something I can play with" steer Claude toward sliders and controls. A plainer description tends to produce a static image instead.